Staff at a nonprofit can put the question "can I use Claude for this?" straight to Claude and receive a reply based on their organization's AI use policy. Skills and Cowork (the mode in which Claude works through a whole task across files and connected tools) must both be enabled for the organization. The capability is the AI use policy lookup skill, part of the Claude for Nonprofits plugin, which verified nonprofits have installed by default.